# How to open a restricted container's network for Claude Code

Claude Code needs its hosts allowlisted in both your proxy configuration and your firewall rules, and containers and other restricted networks are where this matters most. These steps cover the API, token handling, and installation for a container that uses the Anthropic API directly; browser sign-in and optional features need further hosts.

1. **Allow `api.anthropic.com`.** It carries Claude API requests, the WebFetch domain safety check, feature flag fetches, and telemetry event logging. If the proxy allows or inspects model requests by URL path, match the `/v1/messages` prefix, since Claude Code can also send them to paths under `/v1/messages/`.

2. **Allow `platform.claude.com` whichever account type you use.** Anthropic Console accounts authenticate there. For claude.ai accounts, OAuth tokens are exchanged, refreshed, and revoked there.

3. **Allow the host for your install method.** The native installer and native auto-updater use `downloads.claude.ai`; on versions prior to 2.1.116 they use `storage.googleapis.com`. For npm and bun installs, the package registry is `registry.npmjs.org`, unless your organization mirrors it.

4. **Account for those hosts' other jobs.** `downloads.claude.ai` also serves plugin executable downloads and update version checks. `storage.googleapis.com` supplies the install counts and metadata shown in `/plugin`. `registry.npmjs.org` provides npm-source plugin packages, plugins' Node.js dependencies, and `npx`-launched MCP servers.

5. **Launch Claude Code.** First-run setup includes a connectivity check. When it can't reach `api.anthropic.com` or `platform.claude.com`, it points you to the network access requirements, so revisit steps 1 and 2.